The proposal-builder skill in Anthropic's small-business plugin draws comparable jobs (past work similar to the job being priced) from several places. A connected ledger, which can be MYOB, NetSuite, QuickBooks, Xero or Zoho Books, supplies invoices with line detail showing what was actually billed. Past proposals in Drive or M365, an uploaded price list or rate card, and anything the owner pastes in also count. When no ledger is connected, the skill uses charge history by customer from PayPal, Square or Stripe; those records hold totals only, so the owner has to supply the line arithmetic.